**`memory_version_id` on the knowledge document created activity**

`memory_version_id` is an optional, nullable string on the `claude_security_knowledge_document_created` activity, which the Claude Compliance API returns from `GET /v1/compliance/activities` when a knowledge document is created in a Claude Security scan project. Its value, such as "memver_...", names the version of the document that the change produced, and so links the event to the document's version history. In the rare case that no version identifier is available for the change, the field is absent.